**I work in clinical informatics and I'm curious how Qualified Health tests its Claude-powered patient-identification platform before health systems start relying on it. What does that process look like?**

Validation happens in stages for every deployment. Qualified Health's platform, built with Claude Sonnet 4.5 to identify patients who qualify for evidence-based interventions, goes through an approach that includes four elements before it sees broader use with partners: retrospective back-testing on historical data, automated evaluations, structured review by physicians, and controlled rollouts. Anthropic's customer story on Qualified Health and the University of Texas System says this process reflects the company's roots in algorithmic safety and clinical rigor. Co-founder Justin Norden's previous company focused on algorithm safety and trust in high-risk environments.